**Writing a client for gateway spend limits**

Automation that manages caps on a Claude apps gateway should send amounts as strings of whole US cents, for example `"50000"` for $500, and expect a `400` from `POST` if it names a different `currency`. For logging, it can read the `request-id` response header on both successful and failed admin calls; failures also place the ID in the body, shaped as `{type: "error", error: {type, message}, request_id}`. These rules are borrowed from Anthropic's Admin API, which the gateway's admin API mirrors.